A setup token has a side effect on a Claude Enterprise MCP tunnel: each install that uses one adds a certificate authority (CA) to the tunnel. An install is one copy of the tunnel stack on a cluster or host, and a single tunnel can have several. The added CA counts toward the maximum of two CAs per tunnel. For example, one Helm install with a setup token takes one of the two places, and a second cluster installed with a setup token takes the other.